PowerPoint (By Anthropic), an extension in the Claude marketplace for controlling Microsoft PowerPoint on macOS, has five presentation-level tools among its 11, meaning tools that concern a presentation as a whole. They are `create_presentation`, `open_presentation`, `save_presentation`, `close_presentation` and `export_pdf`. As the names indicate, they cover creating, opening, saving and closing a presentation, and exporting to PDF.